# How to order your organization's mods around user-installed mods in Claude Code

Claude Code has two settings that place the mods of managed plugins relative to the mods a user installs. `prependPlugins` runs the listed plugins' mods before every user-installed mod, and `appendPlugins` runs them after. Each list is followed in the order written.

1. In managed settings, register the marketplace that holds your plugin under `extraKnownMarketplaces`.
2. Turn the plugin on in `enabledPlugins`.
3. Add its id to one of the ordering keys. Both take an array of `plugin-name@marketplace-name` strings, and both are unset by default.
4. If you set `prependPlugins` in managed settings, name `sec-default@builtin` in the list. That entry keeps the built-in guard.

The following `managed-settings.json` registers `acme-tools` from a local directory, enables `acme-guard`, and runs its mods first with the built-in guard retained:

```json
{
  "extraKnownMarketplaces": {
    "acme-tools": {
      "source": { "source": "directory", "path": "/opt/acme/claude-plugins" }
    }
  },
  "enabledPlugins": { "acme-guard@acme-tools": true },
  "prependPlugins": ["acme-guard@acme-tools", "sec-default@builtin"]
}
```

To run a plugin's mods last instead, enable that plugin and write, for example, `"appendPlugins": ["acme-audit@acme-tools"]`.

Two rules can change the result. An id that appears in both arrays is prepended, so adding it to `appendPlugins` does not move it while it remains in `prependPlugins`. In managed settings, Claude Code also skips any id whose plugin doesn't count as your organization's, whichever of the two lists it appears in.